Half of what a sports analytics bot can do runs in the developer's own backend, such as querying a database of match statistics. The other half is carried out on the platform's side. One piece of code sends the request, runs whatever the model asked for, returns the results and repeats.

On Claude Platform the first kind are client tools, the second kind are server tools, and the repeating code is the tool loop. An application that uses both kinds should have its tool loop checked when it migrates to Claude Opus 5.6. This holds for any starting model, including Claude Opus 5.5 and Claude Sonnet 5.6.

The check matters because changing only the model ID isn't a complete migration of Messages API code. The developer runs questions that trigger both kinds of tool against `claude-opus-5-6` in a development environment before switching production traffic.